**Questions a nonprofit treasurer asks about Claude**

Claude for nonprofits is sold at nonprofit pricing on the Claude Team and Enterprise plans. The answers below cover cost and account terms.

**Will the discount run out after a year?**
The discount is tied to status and not to a set term. It remains active for as long as the organization keeps its nonprofit status.

**We are tax-exempt. How is that reflected on our invoices?**
Send the organization's tax exemption certificate to Anthropic through support. Two things follow: the organization receives a refund, and the exemption is applied to future invoices.

**There are only three of us. Are we too small?**
No. The Team plan at nonprofit pricing requires a minimum of 2 seats, so an organization with fewer than five employees can subscribe. A three-person staff clears that minimum.

**What if a single person needs Claude?**
Claude Pro is available to individual users at $20/month.

**Does Anthropic train models on what our staff enter?**
By default it does not. Data from Team and Enterprise accounts is not used for model training by default, and a nonprofit-priced account is a Team or Enterprise account. Anthropic's Privacy Center and Trust Center describe this in more depth.

**Where are the current prices?**
They are published on the nonprofit solutions page, and Enterprise pricing is handled by Anthropic's sales team.